A per-user OpenSSH client, an SSH client under `AppData\Local` that `sshClientPath` names for Claude Desktop 4.4212.0 or later on Windows, doesn't make the connection while Claude Desktop has administrator rights. The way that the app was launched is therefore worth checking when an SSH remote session fails. Besides the direct case of being started as administrator, Claude Desktop can have administrator rights when a service, a scheduled task, or an SSH session starts it.